Running past the runtime budget is one way the pipeline behind a Claude Managed Agents dream can fail, and it is reported as `timeout`. Dreams (research preview) curate agent memory and provision working storage to do so; hitting the organization's memory-store cap at that step yields `memory_store_org_limit_exceeded`. A pipeline failure that fits no classification shows up as `internal_error`. Error handling should allow for values beyond these, since the known list is not exhaustive. Each of these strings appears in the dream's `error.type`.